A factory's maintenance assistant runs under SPIRE, the reference implementation of the SPIFFE workload identity standard, and needs to call the Claude API. The team has no public web endpoint that publishes its token signing keys, and the developer asks how Anthropic could check the assistant's tokens without one.

Anthropic's Workload Identity Federation offers two modes for registering a SPIFFE issuer. With `discovery` mode, Anthropic reads an OIDC discovery document from a publicly reachable HTTPS URL. In SPIRE, the OIDC Discovery Provider serves that document. With `inline` mode, the team exports the JSON Web Key Set (JWKS) and registers it with Anthropic directly.

For the factory, `inline` fits, since it rests on the exported JWKS in place of a public discovery endpoint. In either mode, the `iss` claim on the workload's JWT-SVIDs (its signed identity tokens) must equal the registered `issuer_url`.